**`@modelcontextprotocol/client` imports**

`@modelcontextprotocol/client` is the package from which a Model Context Protocol (MCP) client imports its building blocks in TypeScript MCP SDK 2.0.0 or higher. The package root provides `Client`, `ProtocolError` and the type `CallToolResult`. The stdio transport class, `StdioClientTransport`, comes from the `/stdio` subpath.

```typescript
import { Client, ProtocolError } from "@modelcontextprotocol/client";
import type { CallToolResult } from "@modelcontextprotocol/client";
import { StdioClientTransport } from "@modelcontextprotocol/client/stdio";
```

`CallToolResult` uses `import type` here because it is a type.